**The agent as it was when a Bedrock session was created**

Each Claude Managed Agents session on Amazon Bedrock has a resolved definition of its `agent`, captured as a snapshot at `session` creation time. Someone who wants to know how the agent was defined at the moment the session came into being is looking for this snapshot. In the beta API, the object type that represents it is `BetaManagedAgentsBedrockSessionAgent`.